**Confirming that Claude Desktop on 3P reaches Google Cloud's Agent Platform**

An answer from Claude to an ordinary message proves that Claude Desktop on 3P is connected to Google Cloud's Agent Platform (formerly Vertex AI), whatever credential kind is in use. Users of **Workforce Identity** or **Interactive sign-in** first complete **Sign in with Google Cloud** once the app has relaunched. The relaunch comes from **Relaunch now** when the settings were saved earlier, and from **Save & Restart** when they weren't. Before either of those, the administrator clicks **Apply Changes** in the in-app configuration window.